**`advisor_caching` and advisor token billing**

`advisor_caching` controls advisor-side prompt caching in the computer-use-best-practices quickstart from Anthropic's claude-quickstarts repository. The advisor is the more capable model that the executor model can consult through the experimental advisor tool. The field's default value is:

```
"5m"
```

According to the README, this caching breaks even at roughly three advisor calls per conversation, so the default suits an agent loop. The per-turn `[usage]` line gains one extra row per advisor call showing the advisor model's tokens, which are billed separately from the executor's.